As a guardrail for non-promptable offerings, which need product-enforced limits, structured outputs have Claude return values such as product IDs. Application code looks those values up, so end customers get the product's own data rather than free text. Two cautions apply. Any schema field that accepts open text provides no limit. Builders who use a customer-managed key should also check what the key turns off or changes, because with some models that includes structured outputs.